**I need the IDs of the events I seeded a Claude Managed Agents session with. Do I have to wait a bit for them to be saved, and where do I find them?**

No waiting is needed. In Claude Managed Agents (beta), each event in `initial_events` is validated, persisted in list order and given a server-assigned ID before the session create response returns. The result is exactly as if you had posted the events to the send events endpoint immediately after creation.

The create response doesn't echo those events, though, so look in the session's event list. In the Python SDK:

```python
for event in client.beta.sessions.events.list(session.id):
    print(event)
```

Here `session` is the object returned by `client.beta.sessions.create`. On Amazon Bedrock, most standard session samples need changes.